**Q: I've built agent systems before. What did Gradial put around the model?**

Gradial integrated Claude into a larger execution harness, the system its team built around the model to carry out enterprise marketing jobs. Anthropic's case study lists four parts:

- An orchestration engine that decomposes marketing jobs into subtasks and routes them to the best model.
- A knowledge graph that stores each customer's brand and workflow context.
- Integration connectors and skills for enterprise marketing systems.
- Governance layers that check every output.

Gradial built the harness as multi-model from the start, and it deploys Claude within it both directly and through different cloud providers.